**What should my prompt say when logging calls with Claude in Chrome?**

*I want Claude in Chrome to log today's calls in Salesforce, but I don't want anything saved until I've looked. How would you word it?*

List the steps, then close with an explicit instruction to hold for review. With Google Calendar and Salesforce logged in, this prompt covers it:

```
Log my calls from today in Salesforce.

Steps:

  1. Go to my Google Calendar and find today's external meetings (skip internal)
  2. For each meeting, look up the attendees in Salesforce
  3. Create an activity log for each call—I'll provide a quick summary of what was discussed
  4. Format each log with next steps included

Do not submit. Show me everything for review before saving to Salesforce.
```

The final line tells Claude to present its drafts to you before any record is saved.